**Authentication methods for Claude Models on Google Cloud (Anthropic managed)**

Claude Desktop on 3P (third-party inference) obtains Google credentials for Claude Models on Google Cloud (Anthropic managed) through one of four methods:

- **In-app Google sign-in** suits users who have their own Google accounts, when the administrator doesn't want to install tools or distribute a credentials file.
- **gcloud sign-in** suits users who have the gcloud CLI and their own Google accounts.
- **Credentials file** applies when the administrator distributes a Google credentials file to devices.
- **Helper script** applies when the organization's own tooling gets Google access tokens.